**Each cloud spells Claude model IDs its own way. When I write an agent for self-hosted Claude Managed Agents, whose spelling do I use?**

Use the Claude API's, for example `claude-opus-5-6`. A self-hosted Claude Managed Agents server translates that ID for the inference provider it is configured to call, so the same agent definition runs without edits on any provider that serves the model.

Two cautions apply. First, a model that is newer than your server's release might have to be added to the server's settings. Second, some tools and agent settings depend on the provider, so look at feature support for a provider before you commit to it.